Marta maintains a booking website and has just opened Claude Code in VS Code for the first time. She expected a question before every step, yet Claude went ahead with several actions and never checked with her. She wonders whether something is misconfigured.

Nothing is broken. Every Claude Code session has a permission mode, and that mode decides which actions Claude may take without asking the user first. For interactive sessions in the terminal and in VS Code, the built-in starting mode is auto mode, where a separate classifier model reviews actions in the user's place.

If Marta prefers to approve edits and commands herself, Manual mode fits her better, and settings exist that change which mode a session starts in. The auto mode default is stated for interactive terminal and VS Code sessions; earlier versions and other surfaces follow their own starting rules.